**First time doing this: does the test agent for a Keycloak realm need some special kind of account? We run self-hosted Claude Managed Agents.**

It gets an ordinary Keycloak user, made with the same steps as for any agent. Add a user with no group, assign roles on the **Role mapping** tab, and link the deployment's identity provider on the **Identity provider links** tab, with the agent ID as **Username** and the grant's `sub` as **User ID**. The difference is the roles. A normal agent gets only the roles of its own scopes, while the test agent gets the role of every scope.

That makes the user risky to keep, because whoever can start the test agent's sessions has every scope. Delete the user after any testing.